To see an endpoint's risks before any protocol text is written, a team can split its request to Claude into two stages. First, Claude is asked to compare the planned primary endpoint with similar trials and FDA guidance, to name risks and alternatives with citations, and to pause there. The user then confirms the endpoint and the sample size assumptions. After that confirmation Claude can write the protocol in the company's template. This is the recommended pattern for prompting the sample Clinical Trial Protocol skill.